**Which parts matter once exploration is over?**

An operations lead is writing an on-call guide. He needs to know which pieces of the sandbox tooling stay relevant in everyday running and which only help while an agent's needs are being learned.

The openshell-policy design in anthropics/claude-quickstarts, which holds Claude Managed Agents sessions in NVIDIA OpenShell sandboxes to a signed limit on network access (the ceiling), divides its parts along its two phases. Discover learns in staging what an agent needs; Run holds the agent to what was agreed.

The core serves both phases: the signed ceiling, the prover client, `prepare`, `verify-sandbox`, `check`, the hook, the ledger, the collector and the kill switch.

Five parts serve Discover: `grow`, `promote`, `shrink`, the breaker and the Claude reviewer. His guide for Run should cover the core list, since proposals are off in that phase.